**Checking how a session's agent is configured**

To see which model, tools, skills and MCP servers a Managed Agents session's agent has, retrieve the session with `GET /v1/sessions/{session_id}` on the Claude API (beta). Those settings come back as `model`, `tools`, `skills` and `mcp_servers`, next to `system`, `name`, `description`, `multiagent`, `version`, `type: "agent"`, an `id` starting with `agent_` and an `execution_identity` like `{"type": "service_account"}`. The Get Session response nests all of them in the session's `agent` object.